Rule 8 of the handoff contracts in Anthropic's claude-for-manufacturing plugin governs how approval is determined for a geometry estimate. A handoff contract defines the shape that one skill emits and another consumes; for the geometry estimate, the consumer is `quote-build`. As the geometry estimate contract applies the rule, the consumer reads the state recorded in the `approval` fields, where `approval.status` is `draft`, `confirmed` or `declined`. It does not infer approval from context.